**Q: Our desktop automation runs Claude Sonnet 5.5 on Amazon Bedrock with `computer_20251124`. Can I just change the model to Claude Sonnet 5.6 and keep that tool?**

You can't keep it. The only form of computer use that Claude Sonnet 5.6 supports is the `computer_toolset_20260801` toolset. All earlier versions of the computer use tool, `computer_20251124` included, get a 400 error.

Your setup is exactly the affected case. For teams starting from Claude Sonnet 5.5 or Claude Haiku 5.5, this change hits code on Amazon Bedrock, because those two models accept `computer_20251124` there. Switch to the toolset, drop the old tool's beta header, and revise your request and agent loop together with the model change.